**The beta value sent when adding a file to a session**

The value `managed-agents-2026-04-01` is what example calls place in the `anthropic-beta` header when they attach an uploaded file to a Managed Agents session through the Claude API. Next to it, the `anthropic-version` header carries `2026-10-21`. In curl, the two lines read:

```bash
-H 'anthropic-version: 2026-10-21' \
-H 'anthropic-beta: managed-agents-2026-04-01' \
```

These headers accompany a beta operation, Add Session Resource, which is reached at `POST /v1/sessions/{session_id}/resources`.